**The installer can't reach claude.ai from inside my locked-down session network. Should I just add claude.ai to the container rules?**

No. Run the step from a host whose egress allows `claude.ai`, and keep session-container egress as narrow as it is. In a Claude Code self-hosted deployment (public beta on Team and Enterprise plans), runner and session traffic doesn't need `claude.ai`, but two host-side flows do reach it:

- The one-line installer fetches `install.sh` from `claude.ai` at install time. Installing with the native installer also needs `downloads.claude.ai` on port 443.
- Interactive `claude auth login` signs in through `claude.ai`, along with `claude.com` and `platform.claude.com`. The guided setup, `doctor`'s signed-in mode, and CI dispatch all use it.